**SEP-2567 on garbage collection and session end**

SEP-2567 (created 2026-03-11) anticipates the objection that removing Model Context Protocol (MCP) sessions loses a lifecycle signal for freeing state. It replies that session end does not deliver this reliably. Clients that scope sessions per app launch never end them, clients that scope them per tool call end them constantly, and others end them at moments uncorrelated with the conversation, such as a page reload or network blip. Stateless HTTP servers behind load balancers never see a connection-close at all.